**Short on inputs? Repeat them more**

Thirty good test cases may be all a team can gather for a Claude app that it plans to tune over many rounds. That does not rule out a sharp enough measurement, because running each case more times compensates for having fewer of them. A team with plenty of material can instead use fifty or more inputs and hold out a random slice. Since either design reaches equal resolution, a hill-climbing eval settles its case count and its reps together, in a single budget.